A consultant is sketching an AI workflow for a client whose sales data lives in half a dozen separate apps. He wants a real example of a team linking a coding assistant to its business systems, and the list of systems it linked. OpusClip, an AI video clipping startup, provides one in Anthropic's case study. Its revenue team uses MCP servers, connectors that give Claude Code access to outside tools, to reach six services: HubSpot, Mixpanel, Zoom, Linear, Clay, and n8n. The Zoom connection is a custom MCP server that the team built with Claude Code, and it pulls all external call transcripts automatically for the weekly revenue report. HubSpot and Linear data feed that same report.